**I thought caching was purely a discount. So why would the first cached call to Claude cost more than an uncached one?**

Because storing content carries a premium, and the savings arrive on later reads. Prompt caching on the Claude API has its own pricing, tied to the base input token price and to the TTL (the cache entry's lifetime):

- A write to the 5-minute cache costs 25 percent more than base input tokens.
- A write to the 1-hour cache costs 2x base input tokens.
- A cache hit costs a fraction of the base input price.

That last fraction is a multiplier set for each model. Don't carry one read price over to every Claude model; use the multiplier of the model you actually call. Uncached content is billed as regular input tokens.